**Two delivery patterns for streamed tool input**

A streaming client might receive a tool's arguments parameter by parameter on one Claude API request and in a single piece at the end of the call on another. Both are expected for tools that use strict tool use (`strict: true`, which enforces the `input_schema`), so a handler shouldn't depend on just one of them. In either pattern, the moment the first input is ready is when the `tool_use` block begins.